**Decision guide: which control should limit an agent's web access?**

Claude Managed Agents offers three places to restrict `web_search` and `web_fetch`, the web tools in `agent_toolset_20260401`.

| Control | Where it is set | When it applies |
|---|---|---|
| Tool domain filter | The tool's entry in `configs` | Any environment |
| `allowed_hosts` | The environment | `limited` networking only |
| Organization settings | Console Capabilities page | The organization's sessions |

**Does the agent run self-hosted or with `unrestricted` networking?** Use a tool domain filter. Those environments put no limit on the web tools. A self-hosted environment does not even run them, because both execute on Anthropic's servers in every environment type.

**Do you know the sites in advance?** Put them in `allowed_domains`, and the tool can reach nothing else. If you only need to exclude a few hosts, use `blocked_domains`. Choose one per entry, since they are mutually exclusive there. Each tool has a separate list, so restricting `web_search` does not restrict `web_fetch`.

**Does the environment use `limited` networking?** Its `allowed_hosts` list has to match the sites too. Weigh each addition, because a host opened for the web tools becomes reachable from the session's sandbox as well.

**Should a rule cover the organization?** An admin can set domain restrictions on the Capabilities page of the Claude Console. They combine with the tool's own list: a search result appears only when both lists allow it, and a fetch yields an error result when either list excludes the URL or a URL that it redirects to.